Reading through a notebook before running it, a platform engineer notices that no password or key appears anywhere in the client setup, and he wonders which login it will use on a machine that has several. The notebook of the knowledge-wiki quickstart (anthropics/claude-quickstarts) constructs `Anthropic()` with no credential arguments. The Anthropic SDK therefore resolves credentials through its standard chain and uses the first one it finds, in this order:

1. `ANTHROPIC_API_KEY`
2. `ANTHROPIC_AUTH_TOKEN`
3. the profile that `ANTHROPIC_PROFILE` names
4. Workload Identity Federation
5. the active `ant auth login` profile

Since the first match is used, an exported API key takes precedence over everything after it, and the active profile from `ant auth login` applies only when none of the four earlier options is found.